**Aiming for two to three consultations per coding task**

Around two to three calls per task, at consistent moments, is the pattern a developer can aim for when a Claude executor model writes code with the beta advisor tool available. Left without system-prompt steering, the executor tends to consult the stronger advisor model too seldom in some domains, coding above all. The remedy is to prepend Anthropic's suggested timing block, then immediately its block on how to treat advice, before the system prompt says anything else about the advisor.